# On-call notes: failed tool calls through our Docker Compose MCP tunnel

Setup: a Claude Enterprise MCP tunnel on one Docker Compose host. The tunnel client holds the connection to Anthropic, and the proxy routes requests to our MCP server.

**09:12** A member reports that Claude can't use the inventory connector's tools.

**09:15** Changed into the install's deployment directory, where Compose diagnostics run unless a step names another place. Pulled 15 minutes of both logs:

```bash
docker compose logs --since 15m tunnel-client
docker compose logs --since 15m mcp-proxy
```

**09:17** Working through the three points of failure in their fixed order: tunnel client to Anthropic, then the TLS handshake between Anthropic and the proxy, then proxy routing to the MCP server.

**09:20** Point one. On Compose this means the `doctor` command, given in the troubleshooting case "The tunnel client never connects". It passed. A pass still has its own case to follow, like any other `doctor` result, so I worked through it before moving on.

**09:26** Point two. The proxy log shows `tls handshake failed` at the time of the member's call. That message, or `refused inner TLS handshake`, places the failure in the handshake between Anthropic and the proxy. Following the troubleshooting for that message now.

**09:28** For whoever takes over, the other outcomes would have meant this:

- A proxy error, a group that covers `421` and redirects, would belong to point three, routing toward the MCP server.
- A `request completed` line would also belong to point three and would carry our server's status.
- Silence about the request in both logs would call for the organization, certificate, and route checks.

These steps also hold for a research preview tunnel, provided that it runs release 3.0.0 or later.